**How to add an instruction partway through a Claude session: Messages API or Managed Agents**

Suppose an operator decides midway through a support session that replies must stay under 100 words. A mid-conversation system message delivers that rule with system authority. The steps differ by product.

**1. Confirm the model.** On the Claude API and on Claude Models on Google Cloud (Anthropic managed), both products support the same set: Claude Haiku 5.5; Claude Sonnet 5.5 and 5.6; Claude Opus 4.8, 5, 5.5, and 5.6; Claude Mythos 5, 5.1, and 5.2; and Claude Fable 5, 5.1, and 5.2.

**2a. With the Messages API, append a message.** Add an entry whose `role` is `"system"` to `messages` at the spot where the rule takes effect, for example after the latest user turn:

```json
{"role": "system", "content": "Keep replies under 100 words."}
```

The prefix before it is unchanged, so with prompt caching enabled the next request still reads that prefix from cache.

**2b. With Managed Agents, send an event.** The event type is `system.message`. Its instruction covers that turn and continues through all subsequent turns. Do not plan on editing the agent's `system` field, which cannot change while a session is running.

**3. Check who wrote the text.** Claude follows system content as operator instructions. The word limit is safe because the operator wrote it. A retrieved document, a web page, or raw tool output is not, since placing it in a system message grants it the operator's authority. Keep outside data in `tool_result` blocks and maintain your jailbreak and prompt injection mitigations.